After you approve the request on Claude's approval page, any sign-up steps of yours should come next, followed by your permission screen. Before approval, you click through your optional **Continue with Claude** page and sign in with the test Claude account. Allowing access should bring you back to Claude, connector connected, and you then remove the custom connector. Along the way, your privacy policy and terms must have been shown ahead of account creation. That order marks a passing test-server check of sign-up from a connector, part of the signing in with Claude beta.